The `custom-connector` skill is not part of any chain in the Claude for Manufacturing plugin. The plugin has five named chains, and this skill sits outside them by design, as `onboarding` does. It is a utility that widens what every other skill can reach. Two metrics are given for it: systems reachable per customer, and time to first data from an unsupported system.